SPIFFE JWT-SVIDs are accepted identity tokens in Workload Identity Federation, the mechanism that exchanges an identity provider's signed JWT for a short-lived Claude API access token. Support is not limited to one issuer. The JWT-SVID may come from SPIRE, from Idira Secure Workload Access, or from another conformant issuer. SPIFFE and Idira Secure Workload Access each have their own provider guide.